Making a lawyer's reading faster, without letting the lawyer skip that reading, is the stated purpose of one skill in the corporate-legal plugin of Anthropic's claude-for-legal GitHub repository. Its summary reminds the user that every cell in the resulting table is a lead, not a finding. The skill that defines itself this way is `tabular-review`, which extracts data points into one row per document.